**Q: Surely a trailing slash on my redirect URL can't be why Zoom rejects my OAuth request with 4709? It points to the same page either way.**

It can be exactly why. Error 4709 is "Redirect URI mismatch", and the Zoom plugin's zoom-oauth skill calls it the most common Zoom OAuth error. The fix it gives is to make the `redirect_uri` in your request match the app configuration exactly, and it specifically says that this includes the trailing slash. If the app configuration has a slash at the end and the request doesn't, or the reverse, the two don't match. The skill has a dedicated guide for this error at `troubleshooting/redirect-uri-issues.md`.